**How to enable Access Transparency for a whole organization**

Access Transparency records views of an organization's covered Claude content by Anthropic employees. It is offered to eligible customers. Your contract terms state eligibility, or your Anthropic account representative can tell you.

First check whether you need to ask at all. An organization with Enterprise Frontier Safeguards or Enterprise Data Controls doesn't have to request it. On Claude Platform, Claude Platform on AWS and Claude Models on Google Cloud (Anthropic managed), it turns on automatically for a workspace once you take certain steps in that workspace.

To get organization-wide coverage, follow these steps:

1. Contact your Anthropic account representative and request Access Transparency.
2. Wait for Anthropic's review. Anthropic confirms that the organization meets the eligibility criteria and then enables the capability at the organization level, which covers all workspaces.
3. Read `anthropic_access` activities from the Compliance API Activity Feed with the Compliance Access Key you already have. If the Compliance API is off for your organization, turn it on and create a key.

The third step involves no new endpoint and no new credentials. Audit, export and SIEM (security information and event management) integrations that you built for the Compliance API still apply, because the events arrive on the feed those integrations already use.

Plan for the setting to stay on. Neither the Claude Console nor the API offers a way to turn Access Transparency off.